One turn in a board-game rules referee produced an unusually long stretch of reasoning about a tiebreak, halfway through a match. The developer deleted just that stretch to save space, and afterwards Claude's reasoning from all the later turns stopped being accepted.

This is how preserved thinking on the Claude API treats a gap. A `thinking` block's `signature` records the previous thinking block along with the conversation, and removing a block from the middle invalidates every thinking block after it.

Trimming from either end behaves differently. Dropping the oldest blocks first, or dropping the most recent ones, costs the reasoning those blocks held, yet the blocks that remain stay valid as long as they are an unbroken run of the original sequence. To be rid of the tiebreak block, the referee can remove it together with every thinking block before it, or every one after it.